A newspaper's web developer asks Claude why the crossword widget fails on load. Claude reports a clean console, though the developer saw a red error in the same tab a minute ago.

Timing or capture explains it. In the browser use tool (`browser_toolset_20260801`), the member tools `read_console` and `read_network` return console messages and network entries supplied by your own browser automation, the software that drives the browser for your application. Two limits follow. They report only what that automation is able to capture, and they report only from the moment it attached to the tab.

An error logged before attachment is outside that window. The developer should attach the automation first and then load the crossword page again, so the failure happens while it is being recorded. If entries are still missing, the next thing to examine is what the automation can capture.